A platform's prompts and instructions end up in a customer's bucket when they are part of that customer's Claude traffic and the customer holds their own bucket under Enterprise Frontier Safeguards (EFS). The stored copy is encrypted and unreadable to the customer's team. EFS calls it Sealed Safety Data. Other, readable records in the same bucket do show part of that text.